A controller at a holding company needs Claude costs for two subsidiaries, each a child organization under the parent. The Claude API's Get Cost By Dimension endpoint offers `organization_ids[]` for this. It takes organization UUIDs or `org_` IDs, requires an API key created at the parent organization level, and pairs with `group_by[]=organization_id` for per-organization rows.

```http
GET /v1/organizations/analytics/cost?starting_at=2026-09-01T00:00:00Z&organization_ids[]=org_...&organization_ids[]=org_...&group_by[]=organization_id
anthropic-beta: analytics-usage-cost-2026-08-24
```

An ID that is not one of the parent's child organizations matches nothing. The report leaves out child organizations with HIPAA readiness enabled, and naming one returns a 400 error. The endpoint is in beta, needs an API key with the `read:analytics` scope or an Admin API key, and is not available to organizations that have HIPAA readiness enabled themselves.